**Whole ID or shortened ID?**

A Client ID such as `0oa1b2c3d4e5f6g7h8i9` identifies one Okta service app, the machine-to-machine application that a workload authenticates as. When a Workload Identity Federation rule for the Claude API is meant to admit that app alone, the ID is copied in full, from first character to last, and no `*` is placed at the end. The field's name contains the word "prefix", but the recommendation for Okta is to pin the exact ID. That field is `subject_prefix`, inside the federation rule's `match` block.